**How does a setup script in Claude Code on the web reach our company's own package registry, and is anything about network connections going away?**

Use `with-network-secrets`, listed under Claude Code 2.1.353 for Claude Code on the web. In a cloud environment setup script, put `with-network-secrets` before a command, and that command can use the environment's network secrets. A company's own registry is the example use case.

One deprecation came in the same release. Connections from cloud sessions to servers that support only DSA or the original Diffie-Hellman are deprecated, and they end on or after January 4, 2027. Update any such servers by that date.